**Self-test with answers: `ant`, the Claude API command-line tool**

**1. How are Claude API resources organized in `ant`?**

Every resource appears as a subcommand. On top of that structure, the tool provides output formatting, response filtering, and file input in YAML or JSON.

**2. True or false: a request sent with `ant` needs a hand-written JSON body, as it does with `curl`.**

False. The CLI constructs the body from typed flags, or from YAML that arrives on stdin.

**3. A long prompt is saved in a file. How does its text get into a string field of the request?**

An `@path` reference makes `ant` inline the file's contents into the field.

**4. A build host has no browser. Can the CLI still authenticate there?**

Yes. Browser sign-in through `ant auth login` is one method among several, and the CLI supports hosts without a browser. The authentication options include an API key, Workload Identity Federation, and Google Cloud credentials for Claude Models on Google Cloud (Anthropic managed).

**5. Write the command that installs release 2.24.0.**

```bash
curl -fsSL https://platform.claude.com/install/ant.sh | sh -s 2.24.0
```

The version is added to the end of the curl install command. Available versions are on the GitHub releases page, github.com/anthropics/anthropic-cli/releases.

**6. Which command enables shell completion in PowerShell, and which one makes it last?**

```powershell
ant '@completion' pwsh | Out-String | Invoke-Expression
ant '@completion' pwsh >> $PROFILE
```

The first line enables completion, and the second appends the script to the PowerShell profile so that it persists across sessions. Both lines put `@completion` in quotes and name the shell `pwsh`.